**Q: I authorized the Claude GitHub App while onboarding in the browser, so I figured Claude Code cloud sessions could now open all my private repos. Is that wrong?**

Yes, authorizing alone doesn't cover every private repository. When you connect GitHub by authorizing the Claude GitHub App during web onboarding, Claude Code cloud sessions can reach any public repository, but only those private repositories that the Claude GitHub App is installed on. If a private repository is out of reach, check whether the app is installed on it.

This connection method is the best fit for browser onboarding and for teams that want Auto-fix for pull requests, since Auto-fix depends on the app being installed on the repository.